**What Linear GraphQL mutations return**

*Q: New to GraphQL here. When I create or change something in Linear, what comes back, and how do I tell whether it went through?*

Write operations in GraphQL are called mutations. In the Linear GraphQL API they take an `input` object and return this shape:

```
{ success, lastSyncId, <object> }
```

The response carries a `success` field, a `lastSyncId` field, and the object itself. The API reference of the linear-api skill, in the Linear plugin of the anthropics/claude-tag-plugins GitHub repository, gives a short rule about this: "Always check `success`." Include that field in the selection of each mutation, such as `issueCreate(input)`, and read it before treating the change as done.